Eighteen months of QuickBooks sales records, a chosen metric and a description of busy and quiet periods: these three things feed a sample content brief for a vintage clothing shop. Revenue is the measure this owner picks. Seasonality is stated by the owner in their own words, with highs in April–May and November–December and a dead stretch in July–August. This set of inputs opens the retail boutique example that accompanies the content-strategy skill in Anthropic's Small Business plugin.